Customers of a custom cake bakery send in pictures of designs they like, and a staff member retypes each one as a written description before the ordering assistant can discuss it with Claude. The retyping step can go, because Claude reads images together with text in a Messages API request.

Two things have to line up for each picture. The first is delivery: the image arrives through a source of type `base64`, `url` or `file`, where `file` points to an image uploaded through the Files API. The second is format. The supported media types are `image/jpeg`, `image/png`, `image/gif` and `image/webp`, so the bakery's upload form should check for those four.

In Python, a message with a hosted picture looks like this:

```python
{
    "role": "user",
    "content": [
        {"type": "image", "source": {"type": "url", "url": "https://example.com/cake.png"}},
        {"type": "text", "text": "List the decorations on this cake."},
    ],
}
```